A customer advocacy writer at a software company has a backlog of success stories and loses most of an afternoon to each first draft. Anthropic's own Customer Marketing team offers a point of comparison. According to Anthropic's January 26, 2026 article on how its marketers build with Claude, that team drafted case studies in 30 minutes, where the job had previously taken 2.5 hours. Anthropic put the total saving at 10 hours per week. The figure concerns drafting specifically, and it was reported by Anthropic as one of several results from teams across its marketing organization that, like growth marketer Austin Lau, were building with Claude.